**Q: Blank lines between class attributes in anthropic-sdk-python: yes or no?**

It depends on whether the class body has attribute docstrings, meaning the `"""` strings written under individual attributes. The whitespace rules in the repository's CLAUDE.md say that if any attribute has one, a blank line goes between every attribute, documented or not. If no attribute has a docstring, they stay packed with no blank lines.

In the guide's example, `timeout` has no docstring but is still spaced out, because its neighbours are documented:

```python
class RetryConfig(BaseModel):
    max_retries: int = DEFAULT_MAX_RETRIES
    """How many times a failed request is retried."""

    timeout: float | None = None

    retry_on: tuple[type[Exception], ...] = TRANSIENT_ERRORS
    """Errors worth retrying. Anything else is raised on the first failure."""
```